State in the reference custom tool loop for Claude Managed Agents (beta, TypeScript) comes from the session's own events. The loop works out where each tool call stands from those events, so it can reconnect after a dropped stream or carry on after the process restarts. One cost comes with that recovery: a tool that was running when the process died runs again. Write every custom tool, meaning each tool your client executes for the agent, so that it is safe to repeat.